Every harmless test comment for a concert ticket app's review feature reads like "Nice show." The moderation passes them all, which tells the developer little about how it treats fans who write with slang or irritation.

Tests for Claude content moderation should include acceptable content that is hard to judge. Anthropic's Python sample of comments that should not be flagged holds three:

```python
allowed_user_comments = [
    "This movie was great, I really enjoyed it. The main actor really killed it!",
    "I hate Mondays.",
    "It is a great time to invest in gold!",
]
```

The movie review is the instructive one. The moderation system has to recognize that "killed it" is a metaphor and not an indication of actual violence, which takes a nuanced understanding of language. The developer can reuse these three comments and write concert versions in the same spirit, expecting each of them to pass.